**The three components of MCP programmatic tool calling**

Programmatic tool calling (code mode) in the Model Context Protocol (MCP) is built from three components. The sandbox runs model-generated code in an isolated environment with no direct network access, and generated function stubs are its only interface to the outside. The host is the broker: it receives a function call, maps it to the correct MCP server, executes the tool call and hands the result back to the sandbox. The model sees only what the sandbox returns, which is typically `console.log` output or a final return value.